**Q: I need to roll a new lint config out to all of our services, each in its own repo. Is that a job for a Claude Code project?**

Yes, one goal across many repositories is a good fit. A project is worth creating when the work has a goal that outlasts one session and keeps producing tasks. Give it a request such as "Bring every service up to the new lint config," and Claude can run a thread (a separate session for one task) per repository, each with its own pull request. The project's Overview pane then shows which pull requests are ready for review.

Claude Code Projects is in public beta on Pro, Max, Ultra, Team, and Enterprise plans, and a project uses your plan faster than a single session does.